# The Claude Messages API: Endpoints and Block Types

The Claude Messages API is organized around two HTTP endpoints. The first, Create a Message, is reached with `POST /v1/messages`. A client sends it a structured list of input messages containing text, images or both, and the model produces the next message in the conversation. The second, `POST /v1/messages/count_tokens`, reports how many tokens a Message contains.

Alongside these endpoints, the API defines many typed objects, and a number of them carry a `type` string that identifies their kind. Two families illustrate the pattern.

Output from bash code execution is represented by `BashCodeExecutionOutputBlock`. It holds a `file_id` string, and its `type` is `"bash_code_execution_output"`, which is also the default. The request counterpart, `BashCodeExecutionOutputBlockParam`, has the same two fields: that `type` value and a `file_id`.

Calls to the browser toolset are represented by tool use blocks, one object per tool. `BrowserCloseTabToolUseBlock` and `BrowserDoubleClickToolUseBlock` are two examples, and they share a common layout:

- `type` is `"tool_use"`.
- `id` is a string that must match the pattern `^[a-zA-Z0-9_-]+$`, which allows letters, digits, underscores and hyphens.
- `name` gives the tool, such as `"close_tab"` or `"double_click"`.
- `toolset_name` is `"browser"`.
- `input` holds the arguments for that particular tool.
- `caller` is a `ToolUseCaller`, which records which party invoked the call. That party is either the model directly or a server tool acting on the model's behalf.

Because both blocks use the same `type` and `toolset_name`, the `name` field is the fixed value that distinguishes a tab-closing call from a double click.